**Three ways to adjust a tunnel listing in Terraform**

When listing tunnels with the Anthropic Terraform provider, which is in public beta, a configuration can adjust three things: how many items are fetched, whether archived tunnels are shown, and which extra values go in the `anthropic-beta` header. The count is the Number argument `max_items`, the archive switch is the Boolean `include_archived`, and the header values are the List of String `betas`. All three are optional, and together they are the full set of arguments on the `anthropic_beta_tunnels` data source, so an empty block is valid.

```hcl
data "anthropic_beta_tunnels" "defaults" {}
```